Schema compilation is a step that the Claude API performs on a JSON output schema before Claude runs. With a large schema, it can add latency to the request. Any edit to the schema triggers it, even one that touches only a `description`. An unchanged schema is not exempt, since compilation can happen again for the same schema.